"Not eligible" is the Zero Data Retention (ZDR) status listed for Anthropic's beta agent harness, with a single exception that has two conditions. The arrangement must be Legacy ZDR, and the entire service must run on the customer's infrastructure, so that the customer keeps the session data. The deployment that fits this exception is called self-hosted Claude Managed Agents. Outside it, Claude Managed Agents does not qualify for ZDR.